**Q: My forked Claude Code skill can't use a tool it needs when it runs in the background. I thought forks were exempt from the background tool restrictions?**

That exemption applies to subagents that fork the conversation, which is a different feature. A skill with `context: fork` starts a subagent of a regular agent type, so the exemption doesn't cover it. When that subagent runs in the background, it gets the narrower tool set that applies to background subagents.

If your skill's steps depend on a tool outside that set, add `background: false` to keep the full tool set:

```yaml
context: fork
background: false
```

With that setting, Claude Code waits for the subagent's result instead of letting you work while it runs.